**We're wiring MCP tool calls into our CI/CD pipeline, and we also have a daemon that hits an MCP server. Which auth approach is recommended?**

Use the OAuth Client Credentials extension for both. It is the recommended Model Context Protocol (MCP) authorization choice in three scenarios:

- a background service or daemon accessing an MCP server
- a CI/CD pipeline calling MCP tools
- a server-to-server API integration

All three are machine-to-machine cases, and the extension authenticates them with the OAuth 2.0 client credentials flow, so no user interaction is needed. Confirm that the MCP client in your pipeline and your daemon explicitly supports OAuth Client Credentials, since the extension is never active by default.